Grasp's listing in the Claude marketplace describes the span of work that the private-market connector is meant to cover. It says that users can "Move from a broad investment thesis to final insights." The listing then makes a further claim about results, saying that the process involves "surfacing the opportunities no one else can." Both statements are the listing's own description of Grasp.